**Q: A colleague told me `/people-report` in Anthropic's human-resources plugin is just a headcount counter. Is that all it's good for?**

No, headcount is only one of its intended uses. The description of the people-report skill, in Anthropic's knowledge-work-plugins repository, names four situations it is meant for. Pulling a headcount snapshot for leadership is the first. The others are analyzing turnover trends by team, preparing diversity representation metrics, and assessing span of control (how many people report to a manager) and flight risk (the chance that employees leave) across an organization. An HR partner who is asked which teams are losing people would use the same skill as one who needs a current employee count.